An event ticketing site drafts venue blurbs in bulk with Claude, and its import script treats every returned item as a finished response. The developer wants it to save the good ones and list the rest for a second look.

Results from the Message Batches API, which handles message requests submitted as a group, each state their outcome. In the Claude PHP SDK, `$entry->result->type` is one of four values: `'succeeded'`, `'errored'`, `'canceled'` or `'expired'`. For a `'succeeded'` entry, the response is read from `$entry->result->message`, for example `$entry->result->message->stopReason`.

```php
$saved = [];
$review = [];
foreach ($client->messages->batches->resultsStream($batch->id) as $entry) {
    if ($entry->result->type === 'succeeded') {
        $saved[$entry->customID] = $entry->result->message;
    } else {
        $review[$entry->customID] = $entry->result->type;
    }
}
```

Both arrays are keyed by `customID`, the label attached to each venue's request, since results can arrive in any order.